**Zed/ClickHouse Sonnet 5 webinar: there are actual product demos, right?**

Right. Anthropic's on-demand webinar "Production-Grade Agents on Claude Sonnet 5: Live with Zed and ClickHouse" includes two live product demos. Zed shows Claude Sonnet 5 running inside its own product, and ClickHouse does the same inside its product. According to Anthropic's listing, the demos use real workflows, and the two companies also present the results they are getting from the model. Zed is represented in the session by Neel Chotai, a Backend Engineer, and ClickHouse by Ryadh Dahimene of AI/ML Product.